A freelance developer named Tobias has copied a path for listing a client's phone numbers into his HTTP client, but he isn't sure what host and version go in front of it.

For the Zoom Number Management API, the base URL is `https://api.zoom.us/v2`. The Number Management reference in the Zoom plugin of Anthropic's `anthropics/knowledge-work-plugins` repository gives that address, and every endpoint path in its inventory begins with `/number_management/`. A full request URL is the base URL followed by the path. The operation that lists phone numbers therefore becomes:

```
GET https://api.zoom.us/v2/number_management/numbers
```

The same rule covers the other areas. SMS campaigns live at `/number_management/sms_campaigns` and plan information at `/number_management/plan`, so Tobias can set the base URL once and append each path.